A GitHub marketplace is one route for sharing a customized Claude plugin with a team. A plugin is a folder of plain-text instruction files, and you push that folder to a GitHub repo that is set up as a marketplace. Teammates add the marketplace in Claude and then add the plugin from it. After you push new changes, they can check for updates.